**Deprecated and renamed Claude Code terms**

Claude Code's deprecated terms still appear in older docs, blog posts and community content. Each one has a current name:

- Headless mode is now non-interactive mode.
- Web session is now cloud session.
- Custom commands are now skills.
- Slash commands are now commands.
- Routines are now cloud scheduled tasks.
- Extra usage is now usage credits.
- The `Task` tool that started subagents is now the Agent tool.

The current names are the ones to use when searching the Claude Code docs.